**The person needed for testing and review of connector sign-up**

Testing and review of beta sign-up with Claude depend on one Claude account holding two positions. That account manages the connector's listing on claude.ai, and it also belongs to a Console Admin. If the listing manager and the Admin are different accounts, the requirement isn't met. Setting up the feature in general requires this same role: Admin in a Claude Console organization.